Sessions, attribution, coverage and conversion metrics should not be conflated when GA4 figures are set beside Microsoft Clarity figures. Automations.app's Microsoft Clarity Skills plugin in the Claude marketplace includes a skill for this comparison, which works on sanitized aggregates from the two tools kept separate. The plugin lists it as clarity-ga4-comparison.